Being an established organization whose existence Anthropic can confirm from public records is what the vendor-link application expects of a Claude customer. Each application gets an Anthropic review that may run for several weeks, so a company seeking zero data retention or the beta Enterprise Frontier Safeguards on requests through a vendor's product should plan for the wait. The vendor's link leads to Anthropic's site for program applications, which refers to the vendor as a partner or platform. That site is the Verification Portal.